Workflows that run on `pull_request_target` or `workflow_run`, and runs started by `github-actions[bot]`, can explain a missing automatic start on a listed bot's pull request in a public github.com repository. They are examples of a broader condition: the failed check's run may have come from someone without write access, or its origin couldn't be read. Claude Code's PR Steward doesn't start on its own in that situation, and posting `@claude steward` as a comment starts it.